Kwame is comparing how Claude Code handles a tricky database migration under two model choices. He has two terminal windows open and wants each one to launch with its own model, without editing any shared configuration file.

`ANTHROPIC_MODEL` fits this. It is the Claude Code environment variable that gives the name of the model setting to use. A variable set in a shell lasts for that terminal session, so each window can carry a different value. In the first window, on macOS, Linux or WSL, he runs:

```bash
export ANTHROPIC_MODEL="<model-setting-name>"
echo $ANTHROPIC_MODEL
claude
```

The `export` line prints nothing on success, and the `echo` confirms that the value is set. In the second window he repeats the commands with the other name. The variable has to be set before `claude` launches.